**Small budget, side project. Which current Claude models cost the least, and how do they differ?**

Look at Claude Haiku 5.5 and Claude Sonnet 5.6. Claude Haiku 5.5 starts from $0.10 per million input tokens and $0.50 per million output tokens. Claude Sonnet 5.6 costs $2 for input and $10 for output.

They share a 1M-token context window, a 128K max output on the synchronous Messages API, and a default effort of `medium` on the Claude API. Both use adaptive thinking, where the model decides how much to think, steered by effort; on Claude Sonnet 5.6 it is always on, while Claude Haiku 5.5 is simply adaptive. Their reliable knowledge cutoffs differ: October 2026 for Claude Sonnet 5.6 and June 2026 for Claude Haiku 5.5.